When a rotation window had no incidents, its handoff report has no Incidents heading at all, rather than a heading followed by "None" or "N/A". Those two placeholders are never written, and every empty section is removed outright. The rule comes from the handoff report template used by the `oncall-handoff` skill, one of the skills in the claude-tag-oncall plugin of anthropics/claude-tag-plugins.